# Code review: CI for a Claude Code plugin marketplace

The repository under review has `.claude-plugin/marketplace.json` at its root and lists two plugins kept in `plugins/formatter` and `plugins/linter`. The proposed check is one line, run at the root:

```bash
claude plugin validate .
```

**Coverage gap.** Given a directory, the validator prefers `.claude-plugin/marketplace.json`, falls back to `.claude-plugin/plugin.json`, and turns to component files last. This line is therefore a marketplace run. Such a run never opens the skill, agent, or command files of plugins listed in other directories, nor the MCP server files those plugins bundle. Each plugin directory needs its own validation. If a `plugin.json` sat beside the root `marketplace.json`, Claude Code v2.1.289 or later would also check that plugin's manifest and component files, but that isn't the layout here.

**Warnings pass.** Unrecognized fields and missing metadata, which the runtime tolerates, don't fail this job. `--strict` counts warnings as errors.

**Output format.** A later job step parses the result, so use `--json`, which emits the report as one JSON object and keeps the same exit codes. The runner needs Claude Code v2.1.259 or later.

Suggested replacement:

```bash
set -e
claude plugin validate . --strict --json
claude plugin validate plugins/formatter --strict --json
claude plugin validate plugins/linter --strict --json
```

**Release step.** The release job runs `claude plugin tag` from the root with no argument. Its `[path]` is the plugin directory and defaults to the current directory, so it should read `claude plugin tag plugins/formatter`. The marketplace file needs no argument, because the command climbs from the plugin directory until it finds a `.claude-plugin/marketplace.json` listing that plugin.